On `anthropic_beta_claude_tag_slack_workspace`, an empty settings object clears `enabled`, `instructions`, `model`, `environment_id`, and `guest_policy`:

```hcl
settings = {}
```

Apply it before destroying the resource if you want the workspace's Claude Tag settings gone, because a Terraform destroy leaves them stored. Two cautions apply: the apply can turn Claude on or off across the workspace, and it fails when the workspace stores a restricted runner pool. The API is in beta for Claude Enterprise organizations only.